Sizing a fallback credit involves a measurement, a cap and a valuation. In this Claude Platform beta, a refused request is retried on a fallback model, and the credit is measured on the prompt as that fallback model counts its tokens. The amount never goes above what the refused request read from its cache. The cache itself is valued at the 5-minute write price. The result appears in the retry's `usage` as tokens moved from `cache_creation_input_tokens` to `cache_read_input_tokens`.